# One Budget, Many Threads: Spending Limits in Claude Managed Agents Multiagent Sessions

In Claude Managed Agents (beta, header `managed-agents-2026-04-01`), a multiagent session lets a coordinator agent delegate work to other agents. Each agent runs in its own thread, a context-isolated event stream with its own conversation history and model. A session budget applies to the session as a whole: it is a single cap that every thread draws from, and no thread has a cap of its own. The amount is expressed in cents, so "500" means $5.

Threads do not all spend at the same rate. Consumption on a thread is priced at the model that served that thread, so a coordinator on one model and workers on a cheaper model are each charged at their own model's prices against the common cap.

Reaching the cap does not stop everything in one instant. Threads pause independently, each with `stop_reason: budget_reached`, and one thread can already be paused while another is still completing a request that was in flight. A client sees each pause as a `session.thread_status_idle` event on the session stream, carrying `session_thread_id`, `agent_name` and `stop_reason`.

That same idle event also fires when a thread is simply awaiting input, so the event name alone does not explain the pause. The `stop_reason` field does, and it has the same shape as `session.status_idle.stop_reason`, the field on the session-level idle event.

One precedence rule governs the session level: a thread that is waiting on `requires_action` outranks the budget cap. A session can therefore have threads paused on the budget while the pending action takes priority for the session as a whole.